**Need Claude's benchmark numbers for Spanish, Portuguese, French, Italian and German.**

These are zero-shot scores on Global-MMLU, a 42-language extension of MMLU, run with adaptive thinking at `max` effort. Each is a percentage of that model's own English score.

| Language | Claude Fable 5.2 | Claude Opus 5.6 | Claude Sonnet 5.6 | Claude Haiku 5.5 |
| --- | --- | --- | --- | --- |
| Spanish | 99.8% | 99.6% | 99.2% | 98.1% |
| Portuguese (Brazil) | 99.4% | 99.3% | 99.1% | 98.1% |
| French | 99.6% | 99.2% | 99.0% | 97.7% |
| Italian | 99.5% | 99.3% | 99.0% | 97.7% |
| German | 99.5% | 99.1% | 98.8% | 97.4% |

Compare down a column, since the figures don't rank models. Within each model, these five languages sit less than 1 percentage point apart, which is within measurement noise.